An online course marketplace generates practice quizzes with several helper agents running at once. The developer fears two things: helpers clobbering each other's files, and a bill that grows with every extra helper on a low-margin product.

Those helpers are subagents, agents to which a lead model delegates parts of a task. Claude Opus 5 coordinates teams of subagents well. It handles writer-verifier patterns effectively, so one subagent can draft quiz questions while another checks them. Cases of agents overwriting each other's work are few with Claude Opus 5.

The bill needs a deliberate limit. Claude Opus 5 delegates more readily than prior models, and for cost-sensitive workloads delegation should be capped. The developer can set a deterministic cap on how many agents may be launched, or give explicit guidance on which scenarios warrant delegation.